# Inputs versus outputs of the `anthropic_beta_tunnel` data source

The `anthropic_beta_tunnel` data source in the Anthropic Terraform provider (`anthropics/anthropic`, public beta) describes an MCP tunnel, Anthropic's path to MCP servers in a private network. Its schema divides into two arguments that you set and five attributes that you can only read.

**What you set**

- `tunnel_id` (String) is required and is the only required argument. It holds the tunnel's ID, which looks like `tnl_...`.
- `betas` (List of String) is optional. Its values go into the `anthropic-beta` header alongside two other sources: the provider's own `betas`, and `mcp-tunnels-2026-06-22`, which is always sent.

**What you read**

- `id` (String) also holds the tunnel's ID.
- `domain` (String) is the tunnel's hostname, assigned by Anthropic.
- `display_name` (String) is a human-readable name of 1-255 characters.
- `created_at` (String) records when the tunnel was created, as an RFC 3339 datetime string.
- `archived_at` (String) records when the tunnel was archived, in the same RFC 3339 format.

**Null values**

Two attributes have a stated null case. `display_name` is null when no name has been set, and `archived_at` is null while the tunnel is not archived.

**`domain` compared with `display_name`**

The two serve different purposes. `display_name` is a label for people and may be absent. `domain` is globally unique and is never given to another tunnel, even once the original tunnel is archived.